**Can I get Claude to build me my own widget for my iPhone Home Screen? I only see the one that opens a new chat.**

Yes. In Claude for iOS, you can ask Claude in a chat to make a widget, then put it on the Home Screen of your iPhone or iPad. These custom widgets are in beta on the Pro, Max, and Ultra plans. The one you're seeing is a separate feature: the Claude widget that starts a new chat, dictation, or a photo. A custom widget is one that Claude builds to your request, such as a water tracker. You'll need the latest Claude app and iOS 26.4 or iPadOS 26.4 or later.